**Q: Are MCP webhook events delivered in order? I assumed a failed one blocks the ones behind it.**

It doesn't block them, and order isn't guaranteed. In SEP-3415, the MCP Events Extension (created 2026-10-05, Final), the MCP server retries each event independently, with exponential backoff, whenever the endpoint answers with a non-`2xx` status (`410` and `413` are non-retryable). This matches the convention used by Stripe, GitHub, Shopify and the Standard Webhooks specification. Concurrent deliveries and retries can therefore arrive out of order.

Two values help your receiver cope. The `webhook-id` header stays the same across retries, so use it to discard a delivery you've already accepted. The `timestamp` field in the event body lets you sort events if your application needs ordering.